**We have budget approved for several rounds of tuning our Claude app against an eval. How do I set up the eval so that money isn't wasted?**

Decide cases and repetitions together before the first round. Tuning in rounds against a score is called hill-climbing, and it works only if the eval has enough resolution to see the improvement you would act on. Two routes reach the same resolution: fifty or more inputs with a random held-out slice, or fewer inputs with more reps per case. For a pass rate, the noise floor is roughly `1/sqrt(n·reps)` for `n` cases, so you can work it out up front. Finding out after several paid rounds that the eval couldn't have detected the win is the expensive way to learn it.